A backend engineer at a small logistics company looks after the instructions that her team's live application sends to a language model. The team plans to move to a newer model and to restructure the system around it, and she wants to hear how others keep such instructions working through that kind of change. She also needs something she can watch on her own schedule.

Code w/ Claude 2026 San Francisco included a session on this subject, titled "How to build and maintain production prompts through model and architecture migration." The event's keynotes, demos, and conversations with the teams behind Claude were recorded and are ready to replay. The recording of this session is listed on claude.com at the session page "sf-the-prompting-playbook", so she opens https://claude.com/code-with-claude/session/sf-the-prompting-playbook to find it.